**Q: I interrupted my Claude Managed Agents session, confirmed it's `idle`, and the tools update still gives me a 400. I was sure `idle` was the only requirement.**

Check for an open workflow run. In the Managed Agents beta (header `managed-agents-2026-04-01`), an agent update returns a 400 error whenever a workflow run is open, and a paused run counts as open just like a running one. The session being `idle` doesn't lift that block.

Your `user.interrupt` didn't help because an interrupt leaves runs open. There are two ways forward. You can send a `user.message` that asks the agent to stop its runs, or you can wait for all of them to end. Once no run remains open and the session is `idle`, retry the update.